**Q: I'm new to automated testing and have just heard about the Qlane connector for Claude. Do I have to configure everything somewhere else first, or can I get going from a chat?**

You can get going from a chat. According to its Claude marketplace listing, the Qlane connector lets you set up testing for a repository from a conversation. The same listing says that you can check that the app starts, also from the conversation.

Qlane is a connector that runs an app and tests it in a real browser. After setup, the listing names further steps that are available: turning a diff into a test plan, starting a test run, or starting a QA baseline that explores the app and writes its test cases.